**Code review question: our Claude project tag client trims and lowercases project IDs, and it reads `allow_any_value` from a database filled last month. Problems?**

Both need fixing. When you call the Claude Admin API's project tag endpoints (beta), treat a project ID as an opaque string and send it unchanged. Remove the trimming and lowercasing, and pass the ID into `{claude_project_id}` exactly as you received it.

A tag key's `allow_any_value` shouldn't be stored between runs. An organization owner can switch it at any time, by moving the key between **Predefined values only** and **Any value** in claude.ai, so last month's copy may be wrong. Get the current setting on every run.